A yes-or-no answer can be collected in an MCP (Model Context Protocol) form-mode `elicitation/create` request by adding a property with `type: "boolean"` to `requestedSchema`. The server may also label the property with `title`, explain it with `description`, and set `default` to a boolean value, as here:

```json
{"type": "boolean", "title": "Display Name", "description": "Description text", "default": false}
```

Apart from `type`, each of those fields is optional. In the 2026-07-28 MCP specification, this property shape is named `BooleanSchema`.